The `print-identity-token` subcommand under `gcloud auth` outputs a Google identity token, which makes it a substitute for sending a `GET` request to the metadata server URL. For Workload Identity Federation to the Claude API, run it with the Anthropic audience and the email flag:

```bash
gcloud auth print-identity-token \
  --audiences="https://api.anthropic.com" \
  --include-email
```

The token it prints is the kind that a Google Cloud workload exchanges for a short-lived Claude API access token.